**Can Claude Managed Agents push a notification to my ops tooling when a deployment gets paused, or do I need a loop that keeps checking?**

Webhooks can push it. On June 30, 2026, webhooks for Claude Managed Agents were extended to cover three lifecycles: agents, deployments and deployment runs. A paused deployment was one of the cases Anthropic named as something you could react to without polling, along with a newly published agent version and a failed scheduled run. The supported event types were grouped as Agent events, Deployment events and Deployment run events, so a pause alert would draw on the deployment group instead of a checking loop.